# On-call notes: three failures in a changelog-digest job

A nightly Python job asks `claude-opus-5-6` to read vendor changelogs through web fetch, the server tool in the Claude Messages API that retrieves webpages and PDFs. Its tool list is:

```python
tools=[{"type": "web_fetch_20250910", "name": "web_fetch", "max_uses": 5}]
```

`type` carries the versioned identifier, `name` is always `web_fetch`, and `max_uses` allows five fetches per turn.

**Monday: every request rejected.** The API answered with a 400 `invalid_request_error` saying that web fetch is not enabled. The job's code had not changed. An organization admin had turned web fetch off on the Capabilities page of the Claude Console (platform.claude.com/settings/capabilities), and with that switch off, a Messages API request that includes the tool fails this way.

**Wednesday: the sixth changelog was missing.** The prompt listed six URLs. The sixth direct call produced a `web_fetch_tool_result` holding an error with the code `max_uses_exceeded`. Monitoring should watch for a second symptom as well: when Claude exceeds the limit from inside code execution, the code execution run ends with an error instead.

**Friday: the limit was hit early in a follow-up request.** A response stopped with `pause_turn` after four fetches, and the job resumed it. Only one more fetch was allowed, because a request that resumes after `pause_turn` continues the same turn and inherits its count. A request whose last message contains nothing but `tool_result` blocks continues the turn in the same way.

Two cases would have counted differently on Friday. Earlier fetches that Claude ran from code execution through dynamic filtering (code that trims content before it enters context, in `web_fetch_20260209` or later) are not carried forward. A turn resumed with a resumption token, part of the Resumable Messages beta, gets `max_uses` applied to each request separately.